**What to check first when a Zoom integration fails**

Auth and app configuration are the starting point for triage of a broken Zoom integration. Request construction or event verification comes second, and SDK initialization or a platform mismatch is third. Fourth is media/session behavior, and the fifth and final step covers MCP transport and capability assumptions. Claude gets this five-step sequence from the "Triage Order" list of debug-zoom-integration, a skill in the partner-built Zoom plugin published in the GitHub repository anthropics/knowledge-work-plugins.